**Q: Across the Zoom Phone directory, emergency, external contact, fax and firmware APIs, where can I use a scope that doesn't end in `:admin` or `:master`?**

Four endpoints list such a scope, and all of them are in the Fax group. "Get extension's fax logs" lists `phone:read:list_fax_log`, "Download fax file" lists `phone:read:fax_log`, and both "Send fax" and "Upload fax file" list `phone:write:send_fax`. Those four also have `:admin` and `:master` variants. Every endpoint under Dial by Name Directory, Emergency Addresses, Emergency Service Locations, External Contacts and Firmware Update Rules shows only suffixed scopes, as do the two remaining Fax endpoints, "Get account's fax logs" and "Get fax log details". This is how the Zoom plugin's granular scopes reference in anthropics/knowledge-work-plugins lays them out.